**Answering a tool call before its result exists**

A tool that runs a long job no longer has to hold up Claude on the Messages API. Since December 9, 2026, an application can reply at once with a `tool_result` block marked as in progress and deliver the actual output later:

```json
"status": "running"
```

In the meantime Claude carries on with other work. If you declared the wait tool in `tools`, Claude calls that tool when nothing remains to do or say before the output comes. Anthropic named this pattern async tools, and only certain platforms and models support it.